**How to set up a client account hub in a Claude project**

A Claude project can serve as a hub for a single client: one workspace whose uploaded files and standing instructions apply to every chat inside it. Use it when you prepare proposals or reports for the same client again and again.

1. **Gather the client's material.** Upload the brand guidelines, past deliverables and communication history to the project's knowledge base, which appears on the right side of the project page under "Context" or "Files."
2. **Give each file a descriptive name.** A name like "Q4-2025-Sales-Report.pdf" says what the document contains, while "report.pdf" does not. Rename generic files before you upload them.
3. **Write specific project instructions.** Project instructions tell Claude how to behave across all conversations in the project. Click "Add" or "+" next to "Instructions," ask Claude to match this client's tone and to reference the client's own context when creating proposals or reports, then click "Save instructions." Spell out what you want, because vague instructions produce inconsistent results. "Use a professional but conversational tone. Avoid jargon when possible." gives Claude more to work with than "write well."
4. **Review the files periodically.** Client guidelines and deliverables change over time. If old versions stay in the knowledge base, Claude's answers can be out of date as well, so check the project now and then and replace stale documents with current ones.

With these pieces in place, a request for a new proposal draws on the client's guidelines and history without your uploading them again.